Before asking Claude for help with a grant report, Beatrice, who directs a community theater, tries to work out which capability each part requires. Should she tell Claude to search first, or to open her budget file, or to calculate something? The planning stalls her.

The unified Claude experience, which joins chat and Claude Cowork in a single conversation, starts from the result instead. Beatrice describes the outcome she wants, and Claude uses the tools that the work needs. Her part is to state the outcome, the format, and the inputs, for example: "Write a two-page grant report as a Word document, working from the attached budget and attendance notes."

This experience is available on Pro, Max, and Ultra plans on web, desktop, and mobile. Team and Enterprise users have it where **Chat and Cowork unified** is turned on.